One request to the Claude API can produce many small messages in return. Asked "What is quantum computing?", Claude can first acknowledge right away that it has the request and is starting to write, then send events such as "Quantum", "computing" and "is", each a fragment of the full answer. The application makes only one request to receive the entire series. This behavior is what happens when streaming is enabled.